A DevOps engineer is wiring up an automated pipeline for a forked demo. Each run should install what the checks need, execute them while measuring how much code they reach, and produce a small image showing that figure.

The test README of the Browser Use Demo in Anthropic's claude-quickstarts repository gives the steps for continuous integration (CI):

```bash
# Install dependencies
pip install -e ".[test]"

# Run tests with coverage
pytest tests/ --cov=browser_tools_api_demo --cov-report=xml --cov-report=term

# Generate coverage badge
coverage-badge -o coverage.svg
```

The first command installs the project with its `test` extras. The second runs the suite with coverage measured for `browser_tools_api_demo` and requests two reports, `xml` and `term`, where the README's other coverage example uses `html`. The last command writes the coverage badge to `coverage.svg`.